**Text already delivered, then a denial**

A user may receive the opening text of a response and then see it end in an error. Under Inference hooks (Claude Enterprise only), this happens when the organization's AI security server, which Anthropic consults for verdicts, rejects the tool calls in that response. The earlier text stays delivered, all of the calls are halted, and the error matches a denied prompt's, with the server's `deny_reason` attached. Had the server answered `allow`, the calls would have run and the response continued. The request being judged here is a tool call frame, which needs no special verdict format or rules.